**Q: Which services does the Zoom plugin's distributed meeting reference lay out, and how do they connect?**

The reference topology in the partner-built Zoom plugin's distributed meeting architecture (repository anthropics/knowledge-work-plugins) has three groups.

An API Gateway feeds a Meeting Command Service, which uses an idempotency store (Redis/Postgres), a token broker, the Zoom REST API and an outbox/event bus.

Webhook Ingress handles Zoom's incoming events. It runs signature verification and URL validation, then passes events to a queue (Kafka/SQS/Rabbit), projection workers that apply events to state, and a meeting state store.

Recovery Services comprise a retry worker, a reconciliation poller that does a REST pull, and a dead letter reprocessor.